**Does a cloud deployment of Claude need refusal handling too?**

A team calling `claude-haiku-5-5`, `claude-sonnet-5-5`, `claude-sonnet-5-6`, `claude-opus-5`, `claude-opus-5-5`, `claude-opus-5-6`, `claude-mythos-5`, `claude-fable-5`, `claude-mythos-5-1`, `claude-fable-5-1`, `claude-mythos-5-2`, or `claude-fable-5-2` is using a model that supports `stop_reason: "refusal"`. Support isn't confined to the Claude API. Microsoft Foundry, Claude Models on Google Cloud in its Google managed and Anthropic managed forms, Claude Platform on AWS, and Amazon Bedrock, bedrock-runtime included, all have stable status for refusal responses.